A developer at an outdoor-gear retailer is adding an assistant to the store's app. Some customers type "blue rain jacket, size M", while others describe a hiking trip, a budget and a bad knee. She wants to know which instructions handle the second kind.

In Anthropic's `anthropics/commerce-agents` GitHub repository, that work belongs to the shopping agent's `search-discovery` skill, at `shopping-agent/skills/search-discovery/SKILL.md`. The shopping agent is the one a business embeds in its app for customers. The skill turns a described need into a shortlist and a pick, and it names four cases: several constraints, a gift, a choice between candidates already in view, and a search that came back empty or sold out. It is not needed when one search for the thing the customer named answers the request, as with the rain jacket.